`{"type": "ephemeral"}` as a top-level `cache_control` value requests prompt caching on each turn of a Claude API message thread, the beta feature that stores a conversation on the server between requests. The request doesn't guarantee a cache entry. Caching begins only once the prompt reaches the minimum cacheable length, and the length that counts is the full conversation together with `system` and `tools`, not just the new messages in the current request.

```python
cache_control={"type": "ephemeral"}
```